**One-hour prompt cache through the gateway**

*Can our Claude apps gateway make prompt caches last longer than five minutes?*

Yes. Add these keys to a policy's existing `code`, `cli`, or `settings` block and restart the gateway:

```yaml
managed:
  policies:
    - match: {}
      cli:
        promptCacheTtl: 1h
        subagentPromptCacheTtl: 1h
```

`promptCacheTtl` requests the one-hour TTL (cache lifetime) for the main conversation. `subagentPromptCacheTtl` is optional and covers subagents, workflows, and background requests. Both need Claude Code v2.1.242 or later on the gateway server and on clients.

Set them only if your upstreams offer the one-hour TTL for every model the gateway serves. If an upstream rejects the TTL, the request fails, and neither the gateway nor Claude Code retries with five minutes. One-hour cache writes also cost more than five-minute writes.